`client.messages.create` in the Python SDK needs three changes when a request with a thinking budget moves to Claude Sonnet 5.6: the model ID, the `thinking` type and a new `output_config`. Before, on Claude Sonnet 4.6:

```python
client.messages.create(
    model="claude-sonnet-4-6",
    max_tokens=16000,
    thinking={"type": "enabled", "budget_tokens": 10000},
    messages=[{"role": "user", "content": "..."}],
)
```

After, on Claude Sonnet 5.6:

```python
client.messages.create(
    model="claude-sonnet-5-6",
    max_tokens=16000,
    thinking={"type": "adaptive"},
    output_config={"effort": "medium"},
    messages=[{"role": "user", "content": "..."}],
)
```

Effort controls how much the model thinks. Besides `"medium"`, it accepts `"max"`, `"xhigh"`, `"high"` and `"low"`.